Hung Bajwa runs a small bakery and asked Claude to chart how his flour costs might move over a year. The first chart was close, but he wanted to change it and look harder at one stretch of months, and he assumed he would have to start over. He doesn't. According to Anthropic's March 12, 2026 announcement of the beta, Claude can create custom charts, diagrams and other visualizations in-line in its responses and then tweak and modify them as the conversation develops. Once Claude has made a visual, Hung can ask for adjustments or ask to dig in deeper, simply by continuing the chat.